**Practice questions: interpreting rows in a Claude usage report**

These questions concern the usage endpoint of the legacy Usage and Cost API, `/v1/organizations/usage_report/messages`, which Claude Console organizations call with Admin API credentials. (New integrations should use the Usage and Cost Analytics API, in beta.)

**1. A report grouped by API key contains usage whose `api_key_id` is `null`. What is a known cause?**
The playground in the Claude Console. Playground requests are not associated with any API key, and neither were requests from the legacy Anthropic Workbench before it, so grouping by key cannot fill the value in.

**2. A parser discards every result with a `null` `workspace_id` as malformed. What is lost?**
Everything attributed to the default workspace. `null` is how that workspace is represented, for usage and for costs.

**3. An administrator finds `svac_...` in the report and cannot locate it among the organization's service accounts. Why?**
It can be an Anthropic-managed service account. Usage from some Claude Managed Agents sessions is reported under such an account, which is not listed with the ones you create.

**4. How do you isolate Priority Tier traffic, and can you then look up its cost in `/v1/organizations/cost_report`?**
Filter or group by `service_tier` and use the `priority` value:

```bash
curl "https://api.anthropic.com/v1/organizations/usage_report/messages?\
starting_at=2025-01-01T00:00:00Z&\
ending_at=2025-01-08T00:00:00Z&\
service_tiers[]=priority&\
bucket_width=1d" \
  -H "anthropic-version: 2026-10-21" \
  -H "x-api-key: $ANTHROPIC_ADMIN_KEY"
```

The cost lookup is not possible. Priority Tier is billed under a different model, and the cost endpoint does not include its costs.